Out of habit, the developer of a museum ticketing assistant wrote a helper that hunts for an identifier starting with `toolu_` whenever a curator approves a group booking. He planned to send that value back as the reference to the call.

Claude Managed Agents wants a different value. In a `user.tool_confirmation` event, which allows or denies a tool call awaiting approval, `tool_use_id` must be the `id` of the tool-use event itself. That ID typically looks like `sevt_...`, and it is not a `toolu_...` ID despite the field's name. The helper is unnecessary, since the value is already on the event that carried `evaluated_permission === 'ask'`. In TypeScript:

```ts
await client.beta.sessions.events.send(session.id, {
  events: [{
    type: 'user.tool_confirmation',
    tool_use_id: event.id, // typically sevt_..., not toolu_...
    result: 'allow',
  }],
})
```

This holds for `agent.tool_use`, `agent.mcp_tool_use` and `agent.custom_tool_use` events.